# Troubleshooting validation in the Claude plugin directory's developer portal

These entries cover the plugin submission form at claude.ai/directory/manage, where the **Validate** button checks a repository and normally produces a report of findings.

### The form shows one error and no findings

A message such as **Couldn’t validate that repository** means that validation stopped before it could produce a report. Certain problems with the repository have this effect, and the tables in the plugin pre-submission checklist label those checks "Validation stops". The absence of findings is therefore no sign that the plugin passed, because no report was made.

### A finding is marked Blocking and the plugin can't be submitted

**Blocking** is the label for the result called Blocks. It prevents submission until two things have happened: the problem is fixed, and the plugin is validated again.

### The fix is pushed, but the report still lists the problem

A report belongs to the single commit that validation read, and later pushes leave it unchanged. On the **Source** step of the same form, select **Re-validate** to get a new report. If that one has no findings with the **Blocks** result, carry on through the form and submit.

### The developer portal isn't available to you

Access to the portal is limited to people who can submit plugins. A contributor without that ability can't run the check personally and needs to ask someone who can submit to select **Validate**.